Team policy at a translation agency says that anything needing a beta header goes through an extra review. The developer of its project assistant wants Claude to keep notes, run shell commands, pause on long jobs and look up terminology online, and she needs to know how many reviews to book.

For these tools on the Claude API, none. The client tools she would use need no beta header: the memory tool (`memory_20250818`), the bash tool (`bash_20250124`) and the wait tool (`wait_20261101`), which is part of async tools. Her application executes client tools against Anthropic's schema.

The server-side web search, web fetch, code execution and tool search tools need no beta header either. Among server tools, the advisor tool and the MCP connector do need one. Model support still varies by tool and tool version, so she checks each against her target model.